**The web search tool in the Claude API and its console setting**

The web search tool is a tool built into Claude that lets it search the internet when a user's question calls for current or specialized information. Claude answers from what the search finds. One prerequisite applies at the organization level: the Web Search tool must be enabled in the settings console before it can be used. That setting is found at https://platform.claude.com/settings/capabilities.